# Verisk XactRestore: natural-language estimating with Claude

Verisk XactRestore is a plugin in the Claude marketplace, presented under the tagline "Natural-language estimating for XactRestore." It connects Claude to XactRestore, a Verisk product, and its intended users are restoration and remodeling professionals. Natural-language estimating means that a professional builds an estimate, and later refines it, by describing in ordinary words the work that needs to be done.

The plugin is powered by pricing and material data from Xactware. With that data behind it, the marketplace listing names four things Claude can do inside XactRestore workflows. It can create rooms in an estimate. It can add line items, which are the individual entries of an estimate, and adjust them. It can apply Quick Estimates, and it can surface pricing details. The listing pairs these abilities with a statement about authority: Claude does this work "while keeping contractors in control of every change."

Three goals are stated for the estimating process itself. According to the listing, the plugin is meant to make estimating faster, more intuitive and easier to review. The listing also gives the reason for those goals, which is that teams should "spend less time wrestling with software and more time helping homeowners." These are the listing's own statements of what the Verisk XactRestore plugin is for.